Looking for an "add one" call, a developer at a ski resort operator wants the lift maintenance channel's Claude to gain a single snow-report add-on. The Claude Tag API (beta, Claude Enterprise organizations only) doesn't edit a Bundle's plugins entry by entry. A Bundle is what gives Claude tools in the Slack channels and workspaces it's attached to, and every update to its plugins replaces the previous list in full.

Adding therefore means reading the list fresh, appending the new ID, and sending everything. Removing means reading fresh and sending the list without that ID. If the read returns one plugin, the Python SDK request that adds a second carries both:

```python
client = anthropic.Anthropic()

client.beta.organization.claude_tag.bundles.plugins.update(
    "capp_011CZkZjLP1cWxj5EtMmdgbq",
    plugin_ids=["plugin_01Hq3vX8kZcN2mB7pR4tY9wL", "plugin_01Mr2wP7sU3aJ8vX5cY6nS9t"],
)
```

Sending only the second ID would remove the first plugin.